**How a plan step can end up: a comparison**

In anthropics/commerce-agents, the shopping agent's `planning-goals` skill divides a customer's goal into steps and tells Claude to give each step its own search, sending all of them in one round. Quantities are sized from the framing facts (goal, people, place, deadline, budget), and the number sized for is written into the plan. What happens to a step depends on what the customer owns and what the search returns.

| Situation | What the skill tells Claude to do |
|---|---|
| The customer already has the step covered | Mark it as covered, run no search and offer nothing to buy |
| A search in this conversation returned the item | Count the step as covered |
| The only match costs more than the step's share of the budget | Keep it on the step, marked over budget |
| The item is out of stock and an in-stock option exists | Give the step the in-stock option |
| The item is out of stock and no in-stock option is given | Note that it is unavailable while the other steps go ahead |
| The search found nothing | Call the step a gap only after a search broad enough to have found its item |

Apart from steps the customer has already handled, coverage requires a search result from the current conversation. The agent's empty-result and stated-constraint rules are applied step by step, which is where the over-budget and gap rows come from. The two stock rows follow from one instruction: "Plan nothing around an out-of-stock item".